Seven skills divide up the work of preparing Etsy listings in one Claude marketplace plugin: listing-from-photo and digital-listing create listings, copy-a-listing reuses an existing one, add-options-and-sizes and add-personalization set up options and custom fields, missing-facts-check finds what a draft lacks, and printify-listing writes text for Printify products. All seven come with Create Listing for Etsy.